`browser_extension_settings` and `is_desktop_extension_allowlist_enabled` are two update types in the Claude Compliance API's `ClaudeOrganizationSettingsUpdated` activity, available from `GET /v1/compliance/activities`. An `updates` entry of type `browser_extension_settings` records a change to the organization's browser extension setting, and its `current_value` and `previous_value` are maps or null. An entry of type `is_desktop_extension_allowlist_enabled` records a change to the desktop extension allowlist setting, and its values are boolean or null.